A buyer for a small gift shop works in Claude most of the day and wants to look for products among online merchants, then check them before she commits to anything. She would like to search within a set of merchants that carries some form of attestation.

The droplinked plugin, listed in the Claude marketplace, addresses this need. Its listing states its purpose as follows: "Discover and verify products across droplinked's KYB-attested merchant network." The plugin therefore covers two jobs, finding products and verifying them, and its scope is droplinked's own merchant network, which the listing describes as KYB-attested.

To get it, she opens the droplinked page at https://claude.com/marketplace/plugins/droplinked and selects "Add to Claude", which opens in a new tab.